Somewhere between 60 and 90 minutes, chosen at random, is the default distance from `iat` to `exp` in one kind of Microsoft Entra token used with Claude API Workload Identity Federation. Tokens from Azure managed identities are different and can span up to 24 hours. The `max_jwt_lifetime_seconds` of `7500` that the Claude Console's **Connect workload** wizard sets covers the shorter default but not the longer one. The short-lived kind is the `client_credentials` token that an AKS pod obtains through Entra Workload Identity.